**`PreToolUse`, `PostToolUse`, and `PermissionRequest` in Claude Code**

These three names are Claude Code hook events, the lifecycle points at which hooks run. `PreToolUse` fires before a tool executes. `PostToolUse` fires after the tool has executed. `PermissionRequest` fires when Claude Code is about to ask you for permission. A hook placed under the wrong event may never run when you expect it to, so verify that you're triggering the right event type when a configured hook doesn't fire.